Invitations and verification emails from the tools that Claude Tag is added to all need somewhere to arrive. The answer is a single inbox, set up once in the company's email admin console as if onboarding a new employee, and reused when each further tool is connected. The name is up to the organization; `claude@yourcompany.example.com` is one example. This mailbox is the email address for Claude that Claude Tag's tool accounts are registered under.